**Q: I always run with `DO_NOT_TRACK` set. I understood that this rules out Remote Control in Claude Code. True?**

Not in general. On a Pro, Max, Ultra, Team, or Enterprise plan, Remote Control, which lets you continue a local session from a browser or the Claude mobile app, remains available with `DO_NOT_TRACK` or `DISABLE_TELEMETRY` set. The condition is that `CLAUDE_CODE_DISABLE_FEATURE_FLAGS` and `DISABLE_GROWTHBOOK` are both unset.

An exception applies when your organization requires Trusted Devices. In that case you need to unset the variable, wherever it's set, to use Remote Control. Your belief may come from older releases: Claude Code v2.1.154 through v2.1.282 showed "Remote Control requires feature-flag evaluation" with either variable set.